**`Stop` hook for typechecking in Claude Code**

A `Stop` hook is the way to have Claude Code, the harness around the model, run a typecheck itself and send Claude back to work when it fails. This differs from a line in the project instruction file `CLAUDE.md`:

```markdown
- Typecheck: pnpm tsc --noEmit
```

That line only tells Claude what the command is, so Claude can check its own work as it goes. It does not make Claude Code execute the check.